Can a session's status alone tell a wind-farm operator whether a turbine-log analysis is still open? The developer assumed that busy meant unfinished and quiet meant finished, and only the first half held up.

In Claude Managed Agents (beta), a workflow run is the background execution of a program that the agent wrote to coordinate many agents, each in its own session thread. While a run is running, expect the session to stay `running`, even during stretches when no thread is working. A paused run behaves differently: it doesn't hold the session in `running`.

So the session can be `idle` with a run still open. At the session's budget, for instance, the idle carries the stop reason `budget_reached`. The operator's dashboard should show that analysis as unfinished until the run sends `workflow_run.status_ended`.